**`deletion_protection` and teardown of the Claude apps gateway AWS Terraform module**

`deletion_protection` is the variable to change before tearing down a trial of the Claude apps gateway AWS Terraform module (anthropics/claude-code). Set `deletion_protection = false`, then run:

```bash
terraform apply
terraform destroy
```

The apply records the new value on RDS and the ALB and flips RDS to `skip_final_snapshot`. It cannot be skipped, because the provider checks the value in state and not in config, so the destroy would otherwise still refuse.